# The export prompt behind a Claude memory import

Moving memory from another AI provider into Claude begins outside Claude. In the legacy memory experience, which a small number of Team and Enterprise organizations still use, the process has three stages: get the memory out of the current service with a prompt, open Claude's import flow, and paste the exported text to import it. Imports are available on the web and Claude Desktop, and they are experimental, so Claude may not always incorporate the memories successfully.

Anthropic recommends a specific prompt for the first stage, written to collect all of a person's context in one chat.

**Shape of the answer.** The prompt tells the other service to list every stored memory, plus context learned from past conversations, inside a single code block for easy copying. Each entry follows the pattern `[date saved, if available] - memory content`. The service is told to keep the person's words verbatim where possible and not to summarize, group, or omit entries. After the code block, it is asked to confirm whether the set is complete or whether more remain.

**Content of the answer.** Six categories are named:

- instructions on how to respond, such as tone, format, style, "always do X" and "never do Y"
- personal details: name, location, job, family, interests
- projects, goals, and recurring topics
- tools, languages, and frameworks in use
- preferences and corrections made to the service's behavior
- any other stored context

**Adjustments.** The wording is not fixed. It can be changed so that sensitive information is left out before anything is imported into Claude. Where the current service can generate files, it can also be asked for a Markdown file of the memory, which serves as a personal record.